A firmware engineer named Tomás works in a lab where machines reach the internet only through an intermediary server. The network team offers him an HTTPS address, an HTTP address, and a SOCKS address, and he wonders which one Claude Code can use.

Claude Code respects the standard proxy environment variables. `HTTPS_PROXY` is the recommended choice, and `HTTP_PROXY` is meant for cases where HTTPS is not available. The SOCKS address is ruled out, because Claude Code does not support SOCKS proxies.

```bash
# Recommended
export HTTPS_PROXY=https://proxy.example.com:8080

# If HTTPS is not available
export HTTP_PROXY=http://proxy.example.com:8080
```

Tomás should take the HTTPS address and export it before launching Claude Code, since variables exported in the shell are read once at startup and a running session doesn't pick up later changes.